A team building a code review service notices that all of its agent sessions share one worker process, so files left by one repository's review are sitting there when the next begins. They want a clean container for every session.

Their setup is a Claude Managed Agents self-hosted environment, where Anthropic runs the agent loop and tools execute on the team's own infrastructure. They started with `EnvironmentWorker.run()`, the SDK's always-on loop, which polls for work and executes tools in the same process. That design is the reason sessions share a home.

The mid-level work poller separates the two jobs. A thin orchestrator iterates over the poller (in Python, `client.beta.environments.work.poller(...)`), and for each `work` item that it yields, the orchestrator starts a fresh container. The orchestrator only claims and dispatches, while the tools run inside the new container.